Launch Phenomenon and Formative Check are the linked first and last phases of a grades 6–8 science lesson in Anthropic's `k12-lesson-plan-creation` skill. The launch presents a specific, complex observable event, posts the unit driving question and connects to the unit storyline. Students write a brief initial explanation before investigating. In the Formative Check they compare that quick-write to their revised explanation and answer, "What changed in your thinking? What specific evidence caused that change?"